**Q: We're about to add our own encryption key to our Claude Enterprise org. Does it cover just the chat text, or uploaded files and backups too?**

It covers more than the text. On Claude Enterprise, a customer-managed encryption key (CMEK) encrypts chat content, including skills and plugins, along with chat attachments and project attachments. Skills supplied by your connectors have two exceptions: cached skill lists and saved skill approvals stay under Anthropic's key.

Chats in the unified Claude experience, which brings chat and Cowork together, are encrypted with your key on the web, in Claude Desktop and in the mobile apps. Backups and snapshots inherit the key, so they are encrypted with it as well.